Up to 24 hours since last use is how long a JSON schema stays cached when a developer sends one to shape Claude's response. The schema is the only item cached: neither the prompts nor Claude's outputs are stored. These terms describe the zero data retention (ZDR) eligibility of Claude structured outputs, which is labeled "qualified" and comes with restrictions for Covered Models.